Rafael tests software for an online bookstore. He is writing mock failures for a tool that updates the store's approved network addresses on the Claude API, and for some errors he cannot find any extra fields to fill in. He wonders whether he has missed something.

He has not. In the Claude API's beta IP Allowlist reference, which covers an organization's list of IP address ranges, four error details objects contain only the `error_code` field:

- `ip_allowlist_busy` (HTTP status 409)
- `ip_allowlist_cannot_remove_last_range` (HTTP status 400)
- `ip_allowlist_changes_disabled` (HTTP status 403)
- `ip_allowlist_version_mismatch` (HTTP status 409)

For example, `BetaIPAllowlistBusyErrorDetails` holds just this:

```
error_code: "ip_allowlist_busy"
```

His mocks for these four need nothing else inside `details`, and the tool must decide what to do from the code alone. Other errors carry more: the details for `ip_allowlist_would_lock_out` also include `current_ip`.